**Switching to a new card or new billing details on a Claude plan**

When the next renewal of a web-purchased Claude Pro, Max, or Ultra plan should go to a different card, or the billing details have changed, the edit is made in Settings > Billing. The newly entered card takes over as the default and is billed from the following renewal onward. To make the change, press "Update" beside the current default payment method, type the new details, and confirm with "Update".